**New here. A turn stopped, one long script is still working, and I'd like to give the agent new instructions. Must I wait for the script to finish first?**

Usually you don't have to. In a Claude Managed Agents session (beta) with async tools, several stops on the primary thread let your next message leave scripts open: a refusal, a `billing_error`, the tool use limit, the compaction limit, and other `exhausted` errors from a model request. In those cases the agent can read your message before the scripts end. Some messages never get in, though. The API rejects one sent while the workspace doesn't allow the session's inference geography, and a message at the budget stop gets a 400 error.